Priya is building a chat assistant for a garden supply shop, and the shop's order system is not connected yet. She wants to know what the assistant's model will see when a customer asks about an order and the backend has nothing to call.

She scaffolded the project with `/scaffold-commerce-agent`, a command in the commerce-builder Claude Code plugin from the anthropics/commerce-agents repository. Every stub it writes in the backend carries a TODO, so the unwired order method is easy to find later. When a backend method raises an exception, the executor (the layer that runs tool calls) passes its `unavailable_text` to the model. The exception to this is an error that `domain_error` maps. That method lives on `BaseToolExecutor` in `commerce-common/commerce_common/execution.py`. Priya's unwired shopping stub simply raises, and the executor answers that the tool is temporarily unavailable.